**Q: New to this. People on my site post pictures with captions, and sometimes you need to see both to judge the post. Is Claude limited to words?**

Claude isn't limited to text. It is multimodal, meaning it handles more than one type of media: it can analyze and interpret content across both text and images. That makes it a versatile tool for comprehensive content moderation in places where different media types have to be evaluated together, which is the case with your picture-and-caption posts. A need for multimodal support is one of the key indicators for choosing an LLM such as Claude over a traditional ML or rules-based approach when you moderate user-generated content in your application.